Cyera, a company of roughly 1,500 employees, had 88% of them using Claude weekly, according to Anthropic's September 15, 2026 article "Building an AI-native revenue organization." Its BDRs (business development representatives) drafted outreach with a skill built using the top performers' best work. Anthropic described that practice as "a quality improvement as much as a time saving."